**Large outputs saved to disk**

Saving large outputs to disk replaced truncation in Claude Code 2.1.2, released on January 9, 2026. The change covered two cases. Large bash command outputs were written to disk so that Claude could read the full content, and large tool outputs were persisted in the same way, with full access provided through file references.